An environment variable left set in a shell can displace the login of the `ant` CLI, the command-line tool for the Claude API. A developer who signed in with `ant auth login` and suspects that other credentials are in play doesn't have to guess. The CLI issues a warning when an environment variable is overriding the login, and the command that shows this warning is `ant auth status`.